Confirming which container images a Claude Enterprise MCP tunnel will run means matching every image reference against a digest you verified. An engineer whose network uses a forward proxy may have built a custom image from a verified one, and the digest expected for it is the engineer's own. The place to make this check, ahead of the install, is each `image` field in `rendered.yaml`, the rendered output of the tunnel's Helm chart.